A city's pothole-and-streetlight reporting app has Claude assign each complaint to one of eight departments. Staff have already labelled 120 past complaints with the correct department. The developer starts drafting a prompt that asks another model whether each assignment "seems right."

Ordinary code can answer that question. In an eval of a Claude-powered application, where each output from a set of test inputs receives a grade, a programmatic check should be preferred over an LLM grader wherever one exists. An LLM grader is a model that judges outputs. It is convenient and usually reasonable, but it can be gamed and can fixate on surface features.

Here the check is a comparison in Python:

```python
passed = output_department == expected_department
```

A model judge remains an option for outputs that no such check can grade, provided that a person reviews graded examples before its rubric is locked in.